Three features are planned for a real estate research assistant on the Claude API. The first looks up a single listing by address. The second follows a property through owner, permit, tax and sale records, one lookup feeding the next. The third pulls every listing in a city and reports the five cheapest per square foot. Which approach suits each?

Programmatic tool calling, where Claude writes a script that calls tools from the code execution container, is the choice in two situations: when many tool calls are chained, and when intermediate results are large and should be filtered before they reach the context window. The records trail is the first situation and the citywide pull is the second. In both, tool results go to the script, and Claude receives only the final output.

The single address lookup meets neither condition. It is one round trip with a small result, so standard tool use handles it.